Editorial approval, link and CTA review, experiments, analytics, UGC rights, community drafts, accessibility and calendars all appear in one Claude marketplace listing for organic social posts. The same listing also claims repurposing, threads, short-video captions, carousel storyboards, copy variants, hooks and post briefs. The plugin whose listing sets out this coverage is Social Posts Skills - Automations.app.